For an agent on a self-hosted Claude Managed Agents server to begin working the moment its session exists, include the opening message in the creation request. The response carries a session ID with the prefix `sesn_`, and a worker for the session's environment runs the agent's built-in tools, `bash` among them. In the Python SDK, the message goes in the `initial_events` list:

```python
import os

from anthropic import Anthropic

client = Anthropic()

session = client.beta.sessions.create(
    agent=os.environ["AGENT_ID"],
    environment_id=os.environ["ENVIRONMENT_ID"],
    initial_events=[
        {
            "type": "user.message",
            "content": [{"type": "text", "text": "Count the files in the working directory."}],
        },
    ],
)
```